A team that calls the Claude API from services written in more than one language cannot assume that fallback middleware looks identical in each SDK, because it differs by language. The middleware's names, options, and retry rules are documented, along with those language differences. On Claude Platform this middleware is called client-side fallback, one of the ways to let another model take over a refused request.